**A reported rise from 78% to 85%**

An accuracy of 85%, up from 78% in the preceding system, was recorded with Claude 3 Haiku generating answers and Claude 3.5 Sonnet judging them. Anyone repeating the evaluation on current models should expect other absolute numbers. The change behind the gain was reranking, in which Claude reorders documents found by vector search before they are used as context. These figures appeared in the Level 3 write-up of the Claude Cookbook guide on retrieval augmented generation, published July 2, 2024.